Eighteen is the youngest age at which a person may create a Claude account or use one, and Anthropic applies that threshold to all users. A 17-year-old, for example, is not eligible to sign up for Claude or to use a Claude account. This rule is Claude's minimum age requirement, and the message that enforces it in the Claude mobile app is the minimum age requirement access restriction.